**In an Agent Skill directory, which files get read, which get executed, and when?**

Anthropic's example `pdf/` Skill shows three different treatments:

```text
pdf/
  SKILL.md
  FORMS.md
  reference.md
  examples.md
  scripts/
    analyze_form.py
    fill_form.py
    validate.py
```

First, `SKILL.md` contains the main instructions and is loaded when the Skill is triggered. Second, the supporting documents are loaded as needed: `FORMS.md` is the form-filling guide, `reference.md` is the API reference, and `examples.md` has usage examples. Third, a utility script such as `scripts/analyze_form.py` is run, not loaded, so Claude executes it instead of reading it in. The same `scripts/` folder also holds `fill_form.py`, which fills forms, and `validate.py`, which handles validation.